**Claude Free, Pro, and Max under the covered-model retention policy**

Claude Free, Pro, and Max, Anthropic's consumer plans, are unaffected by the covered-model retention policy effective June 9, 2026, which retains prompts and outputs of Mythos-class models and other designated models for 30 days. This holds across the web, desktop, and mobile apps, including Claude.ai and Claude Code. The reason is that Anthropic already retains inputs and outputs on these surfaces.